A branded company profile slide is still possible when no PPT template skills are present. In that situation Claude is instructed to request the path to a branded PowerPoint template file. Given a file, it studies the structure and layouts and selects one appropriate for one-pager content. Without a file, it falls back on a clean professional format. These instructions come from the template check in `/one-pager`, the strip profile command of the Investment Banking plugin in Anthropic's anthropics/financial-services repository.